A bootcamp runs its teaching laptops under a Claude Team plan. The head instructor wants students in Claude Desktop's Code tab to stay out of two permission modes, and a sticky note on each screen hasn't worked.

Two Claude Code managed settings, which override project and user settings, handle this. Setting `permissions.disableBypassPermissionsMode` to `"disable"` prevents users from enabling Bypass permissions mode. Setting `disableAutoMode` to `"disable"` makes Auto mode unavailable in the mode selector, and this key is also accepted under `permissions`.

```json
{
  "permissions": {
    "disableBypassPermissionsMode": "disable"
  },
  "disableAutoMode": "disable"
}
```

She can put these keys in the managed settings file or push them through the admin console. If she later prefers to keep Auto mode and shape it instead, the `autoMode` key customizes what the auto mode classifier trusts and blocks across the organization.